A user profile, with an ID of the form `uprof_…`, represents one customer inside the app owner's organization in Claude Platform OAuth linked billing, which is in beta. The app owner creates the profile in order to link that customer. Once the customer links, a connection exists: a record, identified by a `connection_id` such as `ocon_01HV9Z`, that ties the customer's Claude organization to the profile. Store both IDs at link time, since later management from the Claude Console or your back end starts from them.